A developer at a travel agency built a planning agent on Anthropic's API that works through group itineraries for hours. He keeps his own prompts short, so he is puzzled that long runs become costly and some stop at the token limit.

His prompts are only one of three things that fill the context window. In a long-horizon agent, meaning one that works over many steps, tool results, the model's own reasoning and user messages all accumulate. This ends in one of two ways: the agent hits the token limit, or he starts paying for context that no longer helps.

He can match each problem to an API feature. Old flight lookups that can be repeated suit tool-result clearing, part of context editing. A lengthy back-and-forth suits server-side compaction, which distills it into a summary. Progress worth keeping between sessions belongs in the memory tool.